**`ant models` no longer takes `--beta`**

`ant models` is the non-beta Models command group in `ant`, the command-line tool for the Claude API. Version 2.0.0 of the CLI is the first to use API version `2026-10-21`, and there the `--beta` flag is removed from these commands. The flag remains available on the beta command group, `ant beta:models`.

```bash
# Before
ant models list --beta "$BETA"

# After
ant beta:models list --beta "$BETA"
```